`docx`, `md` and `best for skill` are three of the stored output preferences in Anthropic's small-business plugin. With `docx`, a skill delivers a DOCX document instead of the HTML artifact page, and with `md` it delivers a markdown file; in both cases it says the preference is the reason. With `best for skill`, the skill chooses per deliverable. A dashboard or screen renders as an artifact, while a proposal, application narrative, redline or anything else submitted, printed or edited elsewhere ships in the document format the skill already names.